An engineer on a recipe-planning app is filling in the design note for a change that makes weekly meal plans generate more quickly. Two lines are still blank: which endpoint the quicker requests use, and whether data retention works differently for them.

The change is fast mode on Claude Platform, enabled with `speed: "fast"` for up to 2.5x higher output tokens per second at premium pricing. It has no endpoint of its own. Requests go to the same Messages API endpoint and get faster inference. Fast mode is eligible for zero data retention (ZDR), and ZDR applies regardless of the speed setting, so it holds for fast and standard requests alike. One condition belongs in the note too: restrictions apply to Covered Models, so the engineer should check whether the app's chosen model is one of them.